**Q: In the Cookbook's RAG evaluation, can a long, thorough answer still fail? I'd expect extra content to make up for a small gap.**

Yes, it can fail, because extra material doesn't offset a missing critical component. The end-to-end evaluation in the Claude Cookbook guide "Retrieval augmented generation" (published July 2, 2024) has an example from its recorded run, where Claude 3.5 Sonnet was the judge model comparing each generated answer with a reference answer.

The reference named three key metrics: accuracy, cost and speed. The generated answer covered accuracy and speed, then added F1 score, consistency, structure and bias/fairness. It mentioned "overall cost" only briefly at the end, without treating cost as a main criterion. The judge counted one of three critical components as missing and returned `<is_correct>false</is_correct>`.